A coding agent that runs on `claude-opus-5-5` can get its plan from `claude-opus-5` or `claude-opus-5-6`, and version order makes no difference among those three. It cannot get a plan from `claude-opus-4-8`, any other Opus 4.x model, or any Sonnet or Haiku model. Outside the Opus 5 group, only Claude Mythos and Claude Fable 5.2, 5.1 and 5 are accepted. Identical limits apply when Claude Opus 5.6 or Claude Opus 5 is the working model, called the executor, in the Claude API's beta advisor tool, where the model supplying the plan is the advisor.